To learn why a Claude Desktop user on an LLM gateway got no Auto mode verdict from the model provider, and which of the no-verdict cases occurred, an administrator needs a fresh export from that user's device. The user selects **Continue** if a card offers that button, then immediately goes to **Help > Troubleshooting > Generate Diagnostic Report** and chooses **Export to file**. Auto mode lines from Code sessions on SSH hosts are absent from this diagnostic report.